Supplier bills land in Helen's main inbox between customer questions and newsletters, and every week the landscaping company owner spends time hunting for them. She would like to stop doing that.

The ap-processor skill in Anthropic's Small Business plugin has a one-time fix under the heading "Set up the inbox once." If the owner has no AP label, meaning a mail label for accounts-payable documents, the skill tells Claude to offer to create one and to give the owner a forwarding address to use with vendors. The skill's claim is that this single change removes most of the manual work permanently.

The label also feeds the top-ranked intake route. The skill ranks bill sources by how clean the data arrives, and a mail AP label or folder in Gmail or Microsoft 365, or a `bills@` alias, comes first.